A DevOps engineer named Tomasz is scripting the setup of new teams at a games studio. One step gives each team's build bot access to that team's workspace. His secrets vault holds an Admin API key, and he wonders whether it will do.

It will not. The beta Claude API endpoint for this step, `POST /v1/organizations/workspaces/{workspace_id}/service_accounts` (Create Service Account Workspace Member), takes only an OAuth access token with the `org:admin` scope, and an Admin API key cannot stand in for it. There are two ways to obtain such a token. Tomasz can sign in from the command line:

```bash
ant auth login --scope org:admin
```

The other source is a workload identity federation (WIF) rule. Whichever route he picks, the resulting token goes in the request's `Authorization: Bearer` header when he adds the service account.